Lucia advises a family whose private equity holdings have grown well past their intended share. She expects to see the overage noted, but she knows those holdings can't simply be sold down.

The portfolio-rebalance-review skill in Anthropic's Claude for Financial Advisors plugin flags positions exceeding the rebalancing band, which defaults to ±5% absolute or the firm's stated band, and Claude asks if it is unknown. Bands may differ by liquidity tier: illiquid sleeves such as private equity, venture and real assets typically carry a wider band than liquid ones. Claude uses what the IPS (investment policy statement) specifies and asks if it doesn't distinguish.

A breach in an illiquid sleeve is a commitment-pacing signal, not a trade instruction, because it can't be traded back. For Lucia's family, Claude surfaces the private equity breach as context instead of generating a change against it.